# Practice problems: pick the key that clears the error

Each problem shows a situation on the Claude Compliance API. A scope is a permission carried by the key sent in `x-api-key`.

**Problem 1.** A 403 `permission_error` message ends with `Needed one of: ['read:compliance_activities', 'read:org_audit']`. How many of the listed scopes must the key carry?

*Solution.* One. `Needed one of:` comes from a read endpoint and lists alternatives. The key's current scopes appear earlier in the message, after `Got:`.

**Problem 2.** Another 403 message uses the label `Needed:` with no "one of". What kind of endpoint sent it?

*Solution.* A delete endpoint, and the scope it names is required.

**Problem 3.** The error in Problem 1 came from `GET /v1/compliance/activities`, the Activity Feed. Name two fixes.

*Solution.* Create a new Compliance Access Key (`sk-ant-api01-...`) that includes `read:compliance_activities`, or use a Claude Console Admin API key (`sk-ant-admin01-...`). The Admin API key must not date from a time when the Compliance API was disabled for the organization.

**Problem 4.** The Security posture endpoint returns a scope 403. Does the Admin API key route from Problem 3 work here?

*Solution.* No. Security posture accepts `read:compliance_org_data`, as do the organizations, roles, groups and effective-settings endpoints. The fix is a new Compliance Access Key with that scope selected.

**Problem 5.** A key holds `read:org_audit` and nothing else. Which of the reads in Problems 3 and 4 succeed on scope?

*Solution.* Both. This read-only audit scope covers all Compliance API read endpoints, so it satisfies the Activity Feed and the organization-data endpoints alike.